Two parallel lists, one of numbers and one of explanations, come back from Claude to a Ruby backend that fills a T-shirt shop's "math collection" listings. The code pairs them by position, and the pairing breaks whenever a number has no explanation.

One object per number solves this. Structured outputs makes Claude's response follow a schema, and the Claude Ruby SDK lets the model classes behind that schema nest. Define the inner record as an `Anthropic::BaseModel` subclass, then use it as the element type of a typed array in a second subclass.

```ruby
class FamousNumber < Anthropic::BaseModel
  required :value, Float
  optional :reason, String, doc: "why is this number mathematically significant?"
end

class Collection < Anthropic::BaseModel
  required :numbers, Anthropic::ArrayOf[FamousNumber]
end
```

Each entry carries its own `value`, while `reason` may be absent. The `doc:` keyword adds a description to that field in the schema. The outer class goes into the request as `output_config: { format: Collection }`.